**Whose name is on a command or edit made through Claude Code?**

A file edit, a Bash command, or a Model Context Protocol (MCP) tool call traces back to the developer who started the Claude Code session, with no separate service account in between. The exception is a Claude Tag channel session, in which Claude acts as the shared identity of the organization instead of as an individual developer. This attribution is visible in the OpenTelemetry events that Claude Code exports.